How the product was obtained reveals which Claude Science it is. Adding it to Claude, whether the user did so or their organization did, and then working on claude.ai or in the Claude desktop app points to the current Claude Science. A separate download named Claude Science, or an install command run on Linux, points to the old Claude Science desktop app, which has closed.